**Fewer permission prompts in auto mode, Claude Code 2.1.218**

Three checks stopped opening permission dialogs in auto mode with Claude Code 2.1.218: the ones for a dangerous `rm`, a background `&`, and a suspicious Windows path. A fourth kind of prompt disappeared in plan mode with auto, the one shown for Bash commands whose read-only nature the static analyzer could not prove. These cases are still evaluated. In each of them, the decision passed to the auto-mode classifier.